A migration assistant has Claude rewrite long source files through a `write_file` tool. One saved file ends in the middle of a function, yet no exception was raised and the arguments looked like an ordinary dictionary with `path` and `contents`.

The tool uses eager input streaming, the Claude API setting (`"eager_input_streaming": True`) that streams tool inputs as they are generated. When the response runs out of output tokens, the Anthropic Python SDK's tolerant parser turns the truncated input into a valid partial object. The signal to check is `stop_reason == "max_tokens"`:

```python
# inside the while loop, after response = stream.get_final_message()
tool_uses = [b for b in response.content if b.type == "tool_use"]
if response.stop_reason in ("end_turn", "refusal") or not tool_uses:
    break
if response.stop_reason == "max_tokens":
    raise RuntimeError("tool input truncated; retry with a higher max_tokens")
```

When tool blocks arrive with this stop reason, the assistant must leave the tool unrun and retry the request with a higher `max_tokens`.